Rotating the key material that encrypts an Anthropic Workspace is done on the cloud KMS, by rotating the underlying customer-managed key there, and the ID in the Terraform configuration does not change. Editing that ID is not an option, because a key attached to a Workspace can be neither swapped nor detached, and Terraform fails any plan that alters it. This write-once rule applies to `external_key_id` on the `anthropic_workspace` resource in the Anthropic Terraform provider.